An open-ended or general-purpose job is not a reason to give an agent the web. In Claude Managed Agents (beta `managed-agents-2026-04-01`), the web tools should be enabled only if the job's description calls for web access. Otherwise each one is switched off with its own object in `configs`, the per-tool list inside the built-in `agent_toolset_20260401` entry. The two tools are named `web_fetch` and `web_search`, and the entry below disables both.

```json
{
  "type": "agent_toolset_20260401",
  "default_config": { "enabled": true },
  "configs": [
    { "name": "web_fetch", "enabled": false },
    { "name": "web_search", "enabled": false }
  ]
}
```